An approval email from Anthropic can arrive while a company's Claude requests through its vendor are still handled as before. The change happens only after the vendor moves those requests, so two messages to the vendor matter: one saying that the company is approved, and one asking whether the move is done. Once it is, the models that require data retention run under the vendor's Legacy zero data retention, provided the vendor has it. Anthropic calls this the data retention exemption, and Cyber Verification Program requests fall outside it.